Sometimes a Model Context Protocol (MCP) server, the service supplying context and capabilities, needs more information from the user. The 2026-07-28 MCP specification handles such server requests through a feature on the client side, the client being the connector inside the host LLM application. Clients may offer this feature to servers, and its name is Elicitation.